**The `N/M cases` badge**

`N/M cases` is the badge that the full viewer, `build-report.mjs`, attaches to a partial run in the claude-api skill's `/claude-api hillclimb` loop. It appears when the report was built before all of a round's eval cases had landed. The lite builder, `build-report-lite.mjs`, has no such badge, and a lower case count is its only sign of an incomplete run. A partial report should not be published, regardless of which builder made it.